**Q: I'm in-house counsel using litigation-legal's chronology skill. I expect the decisions and holds we log in `history.md` to appear on the timeline. Will they?**

They won't, by design. In `--matter` mode, the default for in-house litigation counsel, this skill from Anthropic's claude-for-legal repository treats `history.md` as the running internal log of decisions, holds and reserve memos, and intentionally keeps that material out of the chronology. The mode reads the case theory and key facts from `matter.md`. It pulls documents from the storage sources declared in the `## Landscape` section of the plugin's CLAUDE.md, such as Google Drive, SharePoint, Gmail, iManage or a CLM. The output is matter-centric: what happened across the dispute, tagged for advocacy use.